A new hire at a solar-panel monitoring company inherits half-finished notes on getting the company's agents to sign tokens for a tool gateway. She can't tell where her predecessor stopped and is tempted to start again from the top.

The notes describe the agent identity issuer in self-hosted Claude Managed Agents, which lets receivers (MCP servers or gateways) verify the tokens. Its setup has six steps, in this order:

1. Choose the issuer URL.
2. Create the signing key.
3. Publish the public keys.
4. Give the server the key.
5. Change the settings file.
6. Restart the server.

Starting over carries a risk. Repeating steps 2 and 3 can overwrite the existing key and publish another one, and receivers then refuse the servers' tokens. She should find out whether a key was already created and published before she runs either step.